`name` and `title` label a `ResourceTemplate`, the Model Context Protocol (MCP) description of a template for server resources, for two different audiences. In schema version 2026-07-28, `name` is required and is intended for programmatic or logical use. The optional `title` is intended for UI and end-user contexts, and it is optimized to be human-readable even for people unfamiliar with domain-specific terminology. If a template provides no `title`, its `name` should be used for display.

```json
{
  "uriTemplate": "file:///{path}",
  "name": "Project Files",
  "title": "📁 Project Files"
}
```